A library's reading-recommendation kiosk tracks its dependencies in a spreadsheet with a single column headed "end date", and the developer has typed November 23, 2026 next to Claude Opus 4.5. That entry confuses two separate events, because the model's lifecycle has three dates:

| Event | Date for Claude Opus 4.5 |
| :---- | :---- |
| Released | November 24, 2025 |
| Deprecated | November 23, 2026 |
| Retires | January 22, 2027 |

November 23, 2026 is the deprecation date. Deprecated means still functional but no longer recommended, so the kiosk keeps working past that day. The value that belongs under "end date" is January 22, 2027, the retirement, about two months after deprecation. Splitting the column into release, deprecation and retirement shows the team the real deadline for moving to Claude Opus 5.6, the recommended replacement.